Before approving a project to run AI agents in the company data center, an infrastructure manager needs to know what his team would be on call for.

With self-hosted Claude Managed Agents, announced by Anthropic in private beta on November 12, 2026, every part of the service runs in the customer's own cloud or on-premise. That includes the harness (the component that calls Claude), the sandboxes (where the agent's code runs), the credentials, and the session history.

His team would operate three things: the Managed Agents server, its database, and the workers where agents run their shell and file tools. This differs from the hosted service on the Claude Platform, where Anthropic runs the infrastructure, and from self-hosted sandboxes, where the customer hosts just the sandbox. His staffing plan should cover the server, the database, and the workers.